**Q: I'm new to Anthropic's legal plugins. If I run the privilege log review on a borderline email, will Claude just decide for me whether it's privileged?**

No. The privilege-log-review skill, invoked as `/privilege-log-review` in the litigation-legal plugin of Anthropic's claude-for-legal GitHub repository, tells Claude not to make close privilege calls. Making close calls heads its list of things the skill emphatically does not do. A borderline email gets the ⚠️ flag, and in this skill ⚠️ means "a human decides." Its stated purpose is to sort the obviously privileged and obviously unprivileged entries so the attorney's time goes entirely to the ones that need thought. Each flag records the specific open question and the evidence cutting each way, so the attorney can decide without re-reading the document cold.